Returning from leave, an in-house IP counsel wants a quick way to see whether anyone assessed a copied-product dispute while he was out. If the team ran the infringement-triage skill from the ip-legal plugin in Anthropic's claude-for-legal repository while that matter was active, the place to look is the matter's `history.md` file. The skill instructs Claude to append a one-line entry to `history.md` whenever a matter is active.

The entry is separate from the triage memo, which is the full document listing the factors that cut toward each party. With matter workspaces enabled and the matter active, that memo is written to the matter's `outputs` folder. The history instruction depends on an active matter, so a triage run without one has no such entry called for.